# Following one research question through a self-hosted Claude Managed Agents server

Suppose web tools are on, and a user asks an agent to compare two open-source charting libraries. Tracing the request shows where each step runs and which control touches it.

**1. The agent decides to search.** If a Claude Managed Agents permission policy requires approval for searches, approval is needed before `web_search` runs. A policy can demand the same before a fetch.

**2. The query leaves.** The inference provider runs the search, not the agent's sandbox. Network rules on the sandbox therefore don't apply. The query goes to the search service that the provider uses, and it can contain text from the session, such as wording from the user's request.

**3. The agent opens a result.** `web_fetch` also runs at the provider, outside the sandbox. The URL itself can carry session text to the site being read.

**4. The page comes back.** If the operator has set `web_tools.max_content_tokens`, that value caps how many tokens of the page the model reads. The cap applies to each fetched page.

**5. The fetch is billed.** Each fetch adds a model request, charged by the inference provider. Reading one page per library adds two.

This path suits agents that research topics or read current documentation, and agents moved from the hosted service that should keep their web access. Where queries and URLs must stay under the operator's control, the alternative is web access through the operator's own MCP server.